A front-end developer added a background lint check to Claude Code that reports its findings when it finishes. She watches the terminal, sees no message, and assumes the check is broken. A moment later, Claude mentions the lint errors and fixes them.

Her check is an async hook, a command hook with `"async": true`, and it is working as designed. After an async hook exits, Claude Code delivers the `additionalContext` and `systemMessage` fields from the hook's JSON response to Claude on the next conversation turn. The person at the keyboard doesn't see the text of either field in the terminal.

Repeated `SessionStart` output is the exception. Claude Code skips it when the text matches what Claude last received from that hook, unless a synchronous `SessionStart` hook has added other text since.